**Q: Claude Code 2.1.207, cloud providers: which default model?**

Claude Opus 4.8. Version 2.1.207 of Claude Code changed the default on three providers: Bedrock, Vertex and Claude Platform on AWS. Each of them defaulted to Claude Opus 4.8 as of that release.

That answer is tied to the version, because defaults changed again later. Claude Code 2.1.354, for example, changed Opus and Sonnet to 5.6 on Google Cloud's Agent Platform and in most Bedrock regions. For 2.1.207 itself, the default on Bedrock, Vertex and Claude Platform on AWS was Opus 4.8.